A newsroom's fact-checking agent routes simple claims to one Claude model and hard ones to another. The editors' status line has to work on both routes, so the developer needs an allowlist. The status line relies on progress updates, the short notes that Claude writes between tool calls, shown on the Messages API by setting `thinking.display` to `"updates"` with the `thinking-display-updates-2026-08-18` beta. The feature is in beta and supports nine models: three Fable, two Mythos, two Opus and two Sonnet. The router can check its choices against this Python set:

```python
PROGRESS_UPDATE_MODELS = {
    "claude-fable-5-2",
    "claude-mythos-5-2",
    "claude-fable-5-1",
    "claude-mythos-5-1",
    "claude-fable-5",
    "claude-opus-5-6",
    "claude-opus-5-5",
    "claude-sonnet-5-6",
    "claude-sonnet-5-5",
}
```